After checking stock, a camera rental shop's bot adds a line to the chat history as if the customer had typed it: "Inventory says: 2 left." That workaround drops the link between Claude's request and the answer.

Client-side tool use on the Claude API has a dedicated shape for this, the `tool_result` block. In Python with the Anthropic SDK, where `response` came from `claude-opus-5-6` and ends in a `tool_use` block, the application appends two messages in order:

```python
tool_use = response.content[-1]
result = "2 left"  # from the shop's own stock function

messages.append({"role": "assistant", "content": response.content})
messages.append(
    {
        "role": "user",
        "content": [
            {
                "type": "tool_result",
                "tool_use_id": tool_use.id,
                "content": f"{result}",
            }
        ],
    }
)
```

Claude's response goes in first, as the assistant turn. The result follows in a user message, and its `tool_use_id` is the `id` of the `tool_use` block that asked for the stock check.